**Stopping your tool code before the point of no return**

Nothing halts your process when Claude Managed Agents closes a call in a session with async tools. Code that is about to delete records should first ask whether the call already has a result. This Python helper collects the IDs of custom tool calls that have one:

```python
closed: set[str] = set()

def note_result(event) -> None:
    if event.type == "user.custom_tool_result":
        closed.add(event.custom_tool_use_id)
```

Skip the step if `call.id` is in `closed`. A self-hosted worker may execute a closed call anyway. The signal of the close is an error `user.custom_tool_result` written by the server, after which your answer is ignored.